An operations analyst at a logistics company wants an AI assistant that can use tools to work with the company's Zoom data. Pleased with the idea, he wonders whether the same assistant could also take over the fixed scheduled jobs that his backend runs. The `choose-zoom-approach` skill in the partner-built Zoom plugin, from Anthropic's knowledge-work-plugins repository, answers the two parts differently.

For AI-agent tool workflows over Zoom data, the skill names Zoom MCP (`zoom-mcp`) as the primary surface, meaning the main Zoom integration product to build on. That covers the assistant. The scheduled jobs fall under a guardrail given to Claude: "Do not replace deterministic backend automation with MCP-only guidance." The skill assigns deterministic backend automation and scheduled jobs to the Zoom REST API (`rest-api`), so the analyst's jobs should not move to an MCP-only design.